# Worked example: getting Remote Control working in Claude Code after the unified HIPAA configuration

Priya's organization is on Claude Enterprise and has the unified HIPAA configuration applied. She holds a custom role. In her terminal, Claude Code refuses Remote Control, and it refuses `--cloud` and `/teleport` as well. Her administrator, Tomás, works through the causes.

**Toggles.** All three are refused because cloud sessions and Remote Control are off. An Owner can turn them on once the unified configuration is applied; under the earlier HIPAA configuration they aren't available. After the wait of at least 1 hour that follows applying, an Owner opens **Organization settings > Claude Code** and turns on **Cloud sessions**, then **Remote Control**.

**Role.** Because the organization uses custom roles, Priya's role needs permissions added at **Organization settings > Roles**. Remote Control requires both the cloud sessions permission and the **Claude Code remote control** permission, so both go on her role. Scheduled tasks have a separate permission, which neither of these replaces.

**Managed settings.** Tomás built the organization's managed settings from the `settings-hipaa.json` example, so they include this key:

```json
{
  "disableRemoteControl": true
}
```

He removes the key. He had also copied it into server-managed settings, so he removes it there too.

**Restart.** Tomás asks Priya and the other developers to restart Claude Code, which is how it picks up the changes.

A restart matters in a second case as well. Priya later runs `/login` to move to a different organization and finds the HIPAA restrictions still in force. Claude Code keeps its HIPAA status until it restarts, and `/login` doesn't end it.